Warp supports linked billing, a feature that is in beta. It has one stated condition: Anthropic must bill your Claude Platform organization directly. When that is the case, you can link the organization in Warp, and Anthropic then bills you for the Claude usage that takes place in Warp. These terms appear on Warp's Claude Marketplace listing.